A network engineer at a logistics firm runs Azure API Management in front of the company's Microsoft Foundry resource. He notices that the desktop app's Claude traffic goes straight to the resource and skips his proxy.

The setting for this in Claude Desktop on 3P (Claude Desktop configured for a third-party inference provider) is `inferenceFoundryBaseUrl`. It is a string key available since version 2.110.0 and is labeled **Azure AI Foundry base URL**. It takes the full base URL of a gateway or proxy, path included, such as `https://llm-gateway.example.com/foundry`, and it replaces the default `https://RESOURCE.services.ai.azure.com/anthropic`. `inferenceFoundryResource` is still required.

He should point it only at a gateway or proxy that his team runs. Each request carries the same credential that the app would send to Foundry, whether that is the user's Entra ID token, the API key or the credential helper script's output.